Elena, a tech lead, has described every screen and database table of an inventory tool, but several decisions still live only in her head: which layer comes first, which packages depend on which, and how the app should be tested. She needs somewhere to record them for the coding agent.

In the archived riv2025-long-horizon-coding-agent-demo repository from Anthropic, `prompts/BUILD_PLAN_TEMPLATE.md` provides `<key_implementation_notes>` to capture important technical decisions and constraints. It lists five topics:

1. Critical implementation paths the agent should follow.
2. Recommended implementation order, meaning which layers to build first.
3. Monorepo structure and build dependencies.
4. Performance considerations.
5. Testing strategy: unit, integration and e2e (end-to-end), and which tools to use.

Elena writes her choices under each topic in her project's `BUILD_PLAN.md`, keeping the ordering consistent with the phased build order the template gives in the same place.